The IT developer at a retail chain on Claude Enterprise has two tickets open. One asks her to cap how much each employee can spend on Claude. The other asks her to adjust how Claude is set up in the company's Slack. She has just labeled the chain's claude.ai projects with cost codes and wonders whether those labels can handle both.

Neither ticket is a job for those labels. Project tags, a beta feature for Claude Enterprise organizations, are labels on claude.ai projects that classify usage and cost for reports. To set a spend limit on each member of the organization, she should use the Spend Limits API. To change Claude's settings in Slack, she should use the Claude Tag API. Despite the shared word "tag", the Slack settings handled by the Claude Tag API aren't related to project tags.